Birthday verses are landing on sympathy cards in a stationery company's draft catalog. Its C# tool sent one prompt per card to Claude in a single bulk job, then saved the first answer to the first card, the second answer to the second card, and so on.

Counting positions fails because `ResultsStreaming`, the Anthropic C# SDK method that reads Message Batches output, can yield results in any order. The link between a request and its answer is `CustomID`, the string label set on each request at submission. Giving each request the card's own code, such as `CustomID = "card-412"`, lets the tool use `item.CustomID` as the key when the result comes back:

```csharp
await foreach (var item in client.Messages.Batches.ResultsStreaming(batch.ID))
{
    if (item.Result.TryPickSucceeded(out var ok))
    {
        foreach (var text in ok.Message.Content.Select(b => b.Value).OfType<TextBlock>())
        {
            Console.WriteLine($"{item.CustomID}: {text.Text}");
        }
    }
}
```